A secondary-school computing teacher hears from a former student about a conference talk on how much AI models can now do without extra code wrapped around them. She wasn't at the event, and she wants to watch the talk herself before deciding whether to mention it to her class.

The talk she is looking for is "The expanding toolkit", a session at Code w/ Claude 2026, Anthropic's Code with Claude event. She doesn't need to have attended, because a recording of the session is available on claude.com. The session's page is at https://claude.com/code-with-claude/session/sf-the-expanding-toolkit, where a short description of the talk appears along with a "Watch recording" link.